A team might be tempted to try its own encryption key on a production Claude workspace and remove it later if something stops working. There is no such rollback, and certain features become unavailable as a result of the change. Reviewing what gets disabled has to happen beforehand. The irreversible step is attaching a customer-managed key, a decision that can arise while configuring the beta Enterprise Frontier Safeguards (EFS) offering.